During code review, Tomás finds that a teammate's support-ticket agent has two context settings, and he cannot tell which one throws away old lookup results and which one rewrites the conversation as a short recap.

In the Claude API's `context_management` parameter, the `type` string of each edit identifies the feature. The type `clear_tool_uses_20250919` is tool-result clearing, which drops old tool results that the agent can fetch again. The type `compact_20260112` is compaction, which compresses the whole conversation in the current window into a summary. A Python request using both, as in the Claude Cookbook (March 20, 2026), passes `betas=["context-management-2025-06-27", "compact-2026-01-12"]`:

```python
context_management = {
    "edits": [
        {"type": "clear_tool_uses_20250919",
         "trigger": {"type": "input_tokens", "value": 200_000},
         "keep": {"type": "tool_uses", "value": 6},
         "clear_at_least": {"type": "input_tokens", "value": 30_000},
         "exclude_tools": ["memory"]},
        {"type": "compact_20260112",
         "trigger": {"type": "input_tokens", "value": 180_000}},
    ],
}
```

The numeric values come from a demo and need tuning for his agent.